**"How AirOps chases friction to build AI products with Claude"**

"How AirOps chases friction to build AI products with Claude" is a session from Code w/ Claude 2026, and a recording of it is available to watch. In the talk, AirOps shared what its description calls "opinionated lessons" from building AirOps Next, the offering made up of Quill, Playbooks and Inbox. AirOps built that work on top of Claude Managed Agents and the Claude Agent SDK.